Agenda items and resolutions in board minutes have to come from somewhere, and the meeting's own materials supply them. For that reason Claude is instructed to ask the user for the agenda and pre-reads, plus slides or a management presentation if the board saw any. A polished agenda is not required, since a rough one gives enough structure. This request is Step 3 (Materials) of board-minutes, a skill in the corporate-legal plugin of Anthropic's claude-for-legal repository on GitHub.